Someone looking for Claude plugins for legal work, financial services or life sciences can get an Anthropic-curated marketplace for each, beyond the Knowledge Work marketplace that comes added by default. The path begins on the Plugins page in Customize (on the web, claude.ai/customize): click "Add," then "Add marketplace." Legal, Financial Services and Life Sciences each have their own "Add" button, and "Done" completes the step. Those choices are listed under Browse Anthropic sources.